Priyanka inherited a web project from a colleague who left last year. Among his notes she finds an old Claude Code configuration entry called `ignorePatterns`, with a comment that it was there to keep Claude away from a secrets folder. She wants to know whether to copy it into her own setup.

She should write the current form. In Claude Code, `ignorePatterns` is deprecated, and the `permissions.deny` key replaces it. That key lists the tool uses Claude Code blocks, as permission rule strings, and it can go in any settings file:

```json
{
  "permissions": {
    "deny": ["Read(./secrets/**)"]
  }
}
```

With this rule, Claude Code excludes matching files from file discovery and search results and denies reads of them. Commands such as a script that opens files itself can still reach them unless the sandbox blocks them.